Forty account managers read the weekly summary that Devon sends out. He has just rebuilt it with Claude Code and is uneasy about a mistake landing in all forty inboxes at once.

Adam Ward, a field marketer at Anthropic, recommends a precaution for this situation. When an automated output is something you share with other people, route the early runs to yourself first, so that you catch the errors before anyone else does.

Early errors do happen. In Ward's weekly sales digest, built with Claude Code, an event had no URL in the source sheet, and an early send carried a plausible-looking link that led nowhere. His team then wrote a hard rule into the prompt: never invent a URL.

Devon makes himself the only recipient for the first runs, reads each one, and widens the list afterward.